**From launch command to configuration entry in Claude for Desktop**

Claude for Desktop starts the C# weather server of the Model Context Protocol (MCP) tutorial by running this command line:

```bash
dotnet run --project /ABSOLUTE/PATH/TO/PROJECT --no-build
```

The app takes the program, `dotnet`, from a field called `command` and the remaining words from a list called `args`. It knows the server as "weather" because that is the key under which those two fields are stored. The whole definition is one entry of `mcpServers` in the configuration file `claude_desktop_config.json`.